**`_meta` and `resultType` in MCP 2026-07-28**

`_meta` and `resultType` are two fields that recur across Model Context Protocol (MCP) messages in protocol version 2026-07-28. On every request, `_meta` carries the protocol version and the client capabilities. Every result has a `resultType` field. In a `tools/call` exchange, the request's `_meta` includes these entries:

```json
"io.modelcontextprotocol/protocolVersion": "2026-07-28",
"io.modelcontextprotocol/clientCapabilities": { "elicitation": {} }
```

The matching result includes:

```json
"resultType": "complete"
```